Omar's question-answering bot passes only the five best passages to Claude. The right passage often sits a little further down the list, and his stopgap has been to send more passages and hope.

Contextual Embeddings fit his problem. The technique has Claude write a short description that situates each chunk within its document, and that description is embedded together with the chunk. The Claude Cookbook contextual retrieval guide (published September 13, 2024) reported that this reduced retrieval failures by about 30-40% across all k values in its codebase evaluation, which tested 5, 10 and 20. A failure means the correct chunk is absent from the first k results, the outcome measured by Pass@k.

According to the guide, the improvement was most pronounced at Pass@5, where precision matters most. That suggests contextualized chunks are retrieved more often and also rank higher when relevant, which matters for a short list like Omar's.